The `stop_reason` value `"max_tokens"` in a Claude API response means generation ended at the request's output token limit. The Claude Cookbook notebook "Sampling responses from Claude beyond the max tokens limit" (published May 8, 2024) shows it with the legacy model `claude-haiku-4-5` and the Python SDK. This request produced four finished stories, then a fifth that broke off mid-sentence with `<story_5>` never closed.

```python
import anthropic

client = anthropic.Anthropic()
message = client.messages.create(
    model="claude-haiku-4-5",
    max_tokens=4096,
    messages=[
        {
            "role": "user",
            "content": """
Please write five stories. Each should be at least 1000 words. Number the words to make sure you don't lose track. Make each story about a different animal.
Put them in <story_1>, <story_2>, ... tags
""",
        },
    ],
)
print(message.stop_reason)  # max_tokens
```